# Questions to ask before running `/bg` in Claude Code

The `/background` command, alias `/bg`, moves the current Claude Code conversation into a background session and frees the terminal. You can find the session later in agent view, the research-preview screen that `claude agents` opens. A few checks prevent lost work.

**Is a monitor running?**
A monitor can't move to the background session, so backgrounding stops it. If a backgrounded subagent owns that monitor, the subagent stops as well. Nothing is stopped silently: whenever work that can't move is running, Claude Code first shows the `Background this session?` dialog for you to confirm.

**Are a dynamic workflow's subagents still working?**
The same dialog tells you how many are active when you press `←` or run `/background`. Suppose it reports three. If you go ahead, those three start over when Claude relaunches the workflow, and they spend their tokens again. Picking `Stay` lets them finish first.

**Will the session lose its setup?**
Configuration from the launch carries through. A session started like this keeps its MCP servers and its extra directory after `/bg`:

```bash
claude --mcp-config servers.json --add-dir ../shared
```

Settings, plugin directories, and the fallback model given as launch flags are preserved in the same way.

**Does backgrounding widen permissions?**
Carrying `--allow-dangerously-skip-permissions` grants nothing new. The flag passes to the backgrounded session so that `bypassPermissions` mode remains reachable there. Using the mode still depends on your acceptance of the bypass disclaimer being on record.